Felix, a front-end developer who installs most tools through npm, tries the same route for Claude Code on Windows. PowerShell stops him with this:

```text
npm : File C:\Program Files\nodejs\npm.ps1 cannot be loaded because running scripts is disabled on this system.
```

The error's category is `SecurityError`. It comes from PowerShell's execution policy, which is blocking the `.ps1` launcher scripts that npm creates for its commands. The same error can show up later with `claude.ps1` as the named file, when someone runs `claude` after an npm install.

Felix has three remedies. He can allow locally created scripts for his user with `Set-ExecutionPolicy -ExecutionPolicy RemoteSigned -Scope CurrentUser`, call `npm.cmd` and `claude.cmd` in place of `npm` and `claude`, or skip npm and install Claude Code with the PowerShell installer, `irm https://claude.ai/install.ps1 | iex`.